The 2026 State of AI Agents Report closes its discussion of Anthropic's 2025 Economic Index with a strategic takeaway: the biggest barriers to enterprise AI value are not model capabilities or costs but organizational readiness, especially around data accessibility and context aggregation. The report argues that companies investing in making their internal knowledge accessible to AI systems will be better positioned to capture value from increasingly capable models.